**The `peers` Map and `recompute()`**

`peers` is the Map in which an MCP App widget records the message of every sibling copy it hears from in a Claude conversation, keyed by `instanceId`. After each entry, `recompute()` checks the stored siblings with `isYounger`, the function that tests whether a sibling is newer, and renders again. A single younger sibling is enough to set `superseded`. In TypeScript:

```ts
const peers = new Map<string, { orderKey: number; seq?: number; instanceId: string }>();

function recompute() {
  superseded = [...peers.values()].some(isYounger);
  render();
}

// inside channel.onmessage
peers.set(msg.instanceId, msg);
recompute();
```